**Q: If the CloudFormation and Terraform files in Anthropic's EFS documentation aren't meant to be run, why are they published at all?**

They're there to be read. The seven-role CloudFormation template and the Terraform file for the Amazon S3 setup of Enterprise Frontier Safeguards (EFS) show each role's full policy, so you and your customer can review them.

Reading is the only use. Don't deploy either copy, and don't lift a trust policy out of one. Both files have headers that explain how to deploy, which can mislead people, and those instructions don't make the published copies deployable: they carry `o-xxxxxxxxxx` in place of Anthropic's AWS organization ID. The file that a customer runs comes from the Create in AWS step of the **Connect storage** dialog box.